**TestDino Plugins: purpose and audience**

TestDino Plugins is the collection of official plugins and integrations for TestDino, the product at app.testdino.com. It links three things to a team's test data: Playwright, CI/CD, and AI coding agents. The link runs through the TestDino MCP server, a remote service that gives an agent a set of TestDino tools. Once it is connected, a user can inspect runs, debug flaky tests and manage manual testing by writing requests in natural language.

TestDino describes the intended users as teams that run Playwright or other automated suites. Such teams have CI results, a history of flaky tests and manual test assets, and they want to reach all three from an AI agent without leaving the editor. Claude Code, Cursor and Codex are the agents given as examples.

The list of supported integrations follows the same outline:

- Playwright
- GitHub Actions / CI/CD pipelines
- MCP-compatible AI agents (Claude Code, Cursor, Codex)

In its table of plugins and integrations, the TestDino Plugins README has a single entry. That entry is testdino-mcp, described as a "Remote MCP server for AI coding agents" and marked Stable. The server's code is kept in the GitHub repository testdino-hq/testdino-mcp.

The README itself appears at testdino/README.md in the GitHub repository anthropics/claude-plugins-community, and it carries a badge showing the MIT license.